To judge how email contributes to growth, a report needs per-campaign opens, clicks and attributed revenue, the share of revenue attributed to email, and the count of subscribers gained and lost over the period. Those come respectively from campaign analytics, e-commerce analytics and audience-growth analytics. In Anthropic's Small Business plugin, the growth-pulse skill pulls all three from Mailchimp and uses them for its campaign return, channel trend and lead volume views.